**Using a gcloud token to stop a work item**

An access token from the gcloud CLI can authorize a request that stops a work item, a unit of work in a Claude self-hosted environment. The header is written `Authorization: Bearer $(gcloud auth application-default print-access-token)`. The project and workspace ID belong in the path, together with the environment ID and work item ID:

```
https://claude.googleapis.com/v1/projects/$ANTHROPIC_GOOGLE_CLOUD_PROJECT/locations/global/workspaces/$ANTHROPIC_GOOGLE_CLOUD_WORKSPACE_ID/invoke/v1/environments/$ENVIRONMENT_ID/work/$WORK_ID/stop
```

A POST to this address is the Google Cloud (Anthropic managed) form of the beta Stop Work endpoint.